`"drop_block"` is the setting that `/claude-api preserved-thinking-migration` uses when its Measure step replays sessions captured from your integration. The `claude-api` skill subcommand then reports which conversations lose `thinking` blocks, at which turn, and why. Replays are real Claude Messages API requests billed at the model's normal rates, sent after the skill states the cost and asks for approval. Each one requests only a few output tokens and sets `tool_choice` to `none`, so no tool runs.